**`text` blocks with and without a `citations` field**

`text` blocks multiply in a Claude Messages API response once citations are enabled: the answer is split across several of them in `content`. A block that states a claim supported by a document carries a `citations` array. A linking block, such as one containing only " and ", has no such field at all. Code must allow for its absence, as this Python loop over the parsed JSON response does.

```python
# body: the parsed JSON response
for block in body["content"]:
    print(block["text"], end="")
    for citation in block.get("citations", []):
        print(f" [{citation['document_title']}]", end="")
```